Where a stream came from determines the correct `isinstance` check in the `anthropic` Python SDK 1.x. A raw stream produced by `create(stream=True)` is still checked with `anthropic.Stream`. An object from `client.messages.stream()` matched `Stream` or `AsyncStream` earlier through a compatibility shim that issued a `DeprecationWarning`; with the shim gone, that comparison returns `False`. For those helper objects, check `anthropic.lib.streaming.MessageStream`, or `AsyncMessageStream` in async code.

```python
# 0.x, for a messages.stream() object
isinstance(x, anthropic.Stream)

# 1.x
isinstance(x, anthropic.lib.streaming.MessageStream)
```